Command-line work by an agent happens in a shell session. That shell is not always tied to one caller: when a Claude Managed Agents (beta) session has async tools, tool calls are made from scripts, and the shell can be used by several of those scripts. The built-in tool that executes bash commands in the shell session is listed as Bash, and its name in configuration is `bash`.